A network engineer is writing outbound firewall rules for machines that run Claude Code sessions behind a gateway. Her instinct is to leave DNS and Anthropic's API open, assuming every runner needs both.

Behind the Claude Code self-hosted Agent Proxy (public beta), a self-hosted runner is allowed outbound access to the proxy only, apart from the exceptions in the runner egress rule, which also says when to limit egress. For the runner's user or pod, she blocks the internet, internal hosts, DNS, and cloud metadata.

She blocks the Anthropic API too, because the proxy carries the runner's Anthropic API calls. Two cases are exempt from that block: runners that register directly, and runners during a proxy rollback.